A grocery price-comparison agent queries one store after another. When a lookup for oat milk returns cow's milk, the developer wants Claude to notice the mismatch and search again instead of carrying the wrong price into the total. He has been bolting validation rules onto every tool.

With thinking on, a prompt can steer how Claude uses it, both before it responds and between tool calls. Thinking between tool calls is called interleaved thinking, and it is the place where a result can be judged before the next action. This prompt asks for that reflection:

```text
After receiving tool results, carefully reflect on their quality and determine optimal
next steps before proceeding. Use your thinking to plan and iterate based on this new
information, and then take the best next action.
```

It directs Claude to assess each store's result and then plan the following lookup.